**Q: Orion plugin for Claude: which tools deal with metrics?**

Five tools in the Orion by Gravity plugin have "metric" in their names:

- `list_metrics`
- `get_metric`
- `get_metric_results`
- `get_metric_insights`
- `execute_metric`

Orion by Gravity is listed in the Claude marketplace as an autonomous AI analyst, and its listing says it connects business metrics with external data sources. In the metric group, one tool name starts with `list_`, three start with `get_` and one starts with `execute_`. Watch the spelling when referring to them: `list_metrics` is plural, while the other four use the singular `metric`. Results and insights have separate tools, `get_metric_results` and `get_metric_insights`.